**At-least-once delivery in the MCP Events extension**

At-least-once delivery is available in all three modes (poll, push and webhook) of the Model Context Protocol Events extension (SEP-3415, created 2026-10-05), under two conditions. The cursor, an opaque stream position, must be backed by a durable upstream, and the client must replay from its last known cursor on reconnect or restart. Emit-only event types are at-most-once across server restarts, because the in-memory buffer and its cursors do not survive. Exactly-once delivery requires the application to deduplicate by `eventId`.